A reply to an AI Companion question can carry an error, so the Windows Meeting SDK example in the partner-built Zoom plugin checks each one before showing it. Inside `onReceiveQueryAnswer`, a failed item is handled by fetching its message text with `GetErrorMsg()`. The answer reaches the user only if the item's `GetErrorCode()` comes back as `MeetingAICompanionQueryRequestError_OK`.

```cpp
void onReceiveQueryAnswer(IMeetingAICompanionQueryItem* pQueryItem) override {
    if (pQueryItem) {
        MeetingAICompanionQueryRequestError errorCode = pQueryItem->GetErrorCode();
        if (errorCode == MeetingAICompanionQueryRequestError_OK) {
            // Display answer to user
        } else {
            const zchar_t* errorMsg = pQueryItem->GetErrorMsg();
        }
    }
}
```